The system prompt of an agent in Claude Managed Agents (beta), stored in the `system` field, defines behavior and persona. A value such as `"You are a helpful coding agent."` says who the agent is. It is distinct from user messages, which should describe the work to be done. Since the agent is reused across sessions, its system prompt stays the same while the tasks in user messages vary.